**Q: I just took over admin duties for our Claude Enterprise org and assumed I could switch on bring-your-own-key encryption myself in settings. Is that how it works?**

Not quite. The feature, customer-managed encryption keys (CMEK), starts with a request to Anthropic. Your organization asks its Anthropic account team for access, and Anthropic enables CMEK. After that, the organization's Owner or Primary Owner connects a key, so check whether you hold one of those two roles. The key is one your organization keeps in its own cloud account, and it is used in place of an Anthropic-managed key to encrypt certain new Claude data at rest. CMEK is offered to eligible Claude Enterprise organizations.